**Our brand has a quirky voice, and I'd hate for a support bot to sound generic. Can a Chatbase agent have its own personality?**

Yes. Companies using Chatbase, the Claude-powered customer support platform, can customize both the personality and the tone of their AI agent. Founder Yasser Elsaid highlighted this in Anthropic's case study and gave an example of how far some customers take it: "A few people use their AI agent as their brand mascot to communicate with customers." Elsaid described this as something a few customers do. The case study also says more generally that the platform helps companies automate support while maintaining their brand voice.